A small team maintains a static-site hosting service with a public command-line tool that developers already use to deploy. They want Claude to handle deployments well, but nobody has time to build and run another hosted service.

They may not need one. A Claude plugin normally reaches a product through an MCP connector, which points at a remote MCP server that the developer builds and hosts. When the product already has a public API or CLI that Claude can use directly, the plugin can leave the connector out. Its skills, the pieces that teach Claude a workflow, teach Claude to use that API or CLI instead.

The team writes skills covering the sequence of deployment steps, the defaults, and what good output looks like, then packages them as a plugin. A plugin with only skills is complete.